Smart reports, which analyze how a team uses Claude, are offered on Claude Enterprise plans. The feature starts out disabled. Being on an Enterprise plan is therefore not enough to run a report: smart reports must first be turned on in the organization's settings, and only then can they be used.